After a successful login, Dmitri's MCP Inspector run prints `auth_required`. He has an access token in hand and wants to send it to his Model Context Protocol (MCP) server directly, but he is unsure how to attach it.

RFC 6750, Bearer Token Usage, is among the specifications that MCP authorization builds on. For his HTTP server at `http://localhost:3000/mcp`, Dmitri sends the token in the `Authorization` header with the `Bearer` prefix:

```bash
curl -i -X POST http://localhost:3000/mcp -H "Content-Type: application/json" -H "Authorization: Bearer <token>"
```

The Inspector prints the same message for a `401` and a `403`, and this request shows which one occurred. With a `401`, he should check the token's `iss` and `aud` claims and whether the two servers' clocks agree. A `403` with `insufficient_scope` points to the token's scope claim. `Authorization` headers and tokens should be removed from logs.